**`tools.mcp_toolset` in the `anthropic_beta_agent` resource**

`mcp_toolset` is a kind of entry in the `tools` list of `anthropic_beta_agent`, the Anthropic Terraform provider's resource for a Claude Managed Agents agent. Each entry configures the tools that come from one MCP server. It has three attributes, all optional in the schema: `mcp_server_name` names the server, `default_config` holds the default configuration for all tools from that server, and `configs` is a list of per-tool configuration overrides.

```terraform
tools = [{
  mcp_toolset = {
    mcp_server_name = "example_server"
    default_config  = { enabled = true }
    configs         = [{ name = "example_tool", enabled = false }]
  }
}]
```